Having no `anthropic_access` events (records of Anthropic personnel viewing data) doesn't mean a Claude Platform workspace's traffic went unscreened. A machine-only check for misuse examines prompts and responses without showing them to any person and without generating that event. It applies wherever Anthropic-managed storage or Enterprise Frontier Safeguards is in use, and it skips Legacy Zero Data Retention (ZDR) workspaces. Anthropic calls it automated safety monitoring.